**An experienced integrator asks:** I already have a helper that builds the spend cap for sessions. Does a deployment need a different schema, and must I recreate the deployment to change it?

**Answer:** Reuse the helper. Claude Managed Agents (beta) takes one `budget` shape for both resources: `"type": "limit"` plus `max_list_cost` holding `amount` (cents, as a string) and `currency`.

```json
{
  "budget": {
    "type": "limit",
    "max_list_cost": { "amount": "750", "currency": "USD" }
  }
}
```

That example is $7.50. No recreation is needed, because a deployment accepts `budget` on update as well as on create. Mind the timing, though: the cap is copied onto a session when the deployment starts it, so an update affects only sessions started afterward. Sessions already running keep the cap they were given.